**Do my customers have to install a browser extension before a support agent can see their screen with Zoom Cobrowse?**

No. The Zoom Cobrowse SDK is a pure JavaScript library, and it works without plugins or browser extensions. What it provides is real-time co-browsing: while a session is running, the support agent watches the customer's browser activity live. The zoom-cobrowse-sdk skill in the partner-built Zoom plugin, published in Anthropic's knowledge-work-plugins repository, lists "No Plugins" among the SDK's features for this reason. The integration work falls on you as the developer, who adds the library to the website, and the customer has no add-on to set up.